**Q: I'm pointing several Claude Managed Agents sessions at one environment. They'll all see the same files on disk, right?**

No. In Claude Managed Agents, an environment defines where sessions run. You create it once and many sessions can reference it, but each session gets its own fresh, isolated container, and no filesystem is shared between them.

The environment's `config.type` is either `cloud`, which Anthropic manages, or `self_hosted`, which runs on your own infrastructure via `ant beta:worker`. Agents are versioned, but environments are not. If you mutate an environment, you should log those changes yourself.